**User feedback in production Claude moderation: the role of `explanation`**

The `explanation` field in Claude's JSON moderation response is how Anthropic's examples give feedback to users. In production, blocked user input or a flagged response should be accompanied by informative, constructive feedback covering why the message was flagged and how to rephrase it appropriately. The Python examples for the Claude API print the field whenever the `violation` flag is true:

```python
if violation:
    print(f"Violated Categories: {', '.join(violated_categories)}")
    print(f"Explanation: {explanation}")
else:
    print("No issues detected.")
```